Writing the script that launches a large benchmark comparison, a DevOps engineer has three questions: how to name the models, who plays the user, and how much to run at once.

The eval-audit-and-sweep skill's tau2-bench reference (Picking the Right Model workshop, anthropics/cwc-workshops) answers each one. Models are addressed through LiteLLM in the form `anthropic/claude-<id>`. The user simulator, the model that plays the user's side of the conversation, is fixed across all cells, where a cell is one combination of agent model, thinking and effort. Inside tau2, concurrency is set to 10. The two flags are:

```
--user-llm anthropic/claude-haiku-4-5
--max-concurrency 10
```

Parallelism also applies one level up: the sweep script launches all cells of all trials as parallel subprocesses. A trial here is an independent rerun.